When a feature was cut from the Model Context Protocol (MCP) Skills Extension before review ended, the reasons for cutting it stayed on record. Anyone who later proposes bringing the feature back then has the earlier objections as a starting point. Implementers should not read these entries as part of the extension, since they describe only what earlier revisions contained. SEP-2640 (created 2026-04-23), which defines serving Agent Skills over MCP, collects them in its appendix called "Deferred Features"; archive distribution is recorded there.